On launch morning, the IT lead at a language school opens the new classroom page and finds the meeting will not load. The browser console reports that resources were "Blocked by CORS policy".

The page uses the Zoom Meeting SDK Web, and the troubleshooting guide in the partner-built Zoom plugin gives two fixes for blocked SDK resources. One is to point the SDK at a helper file during initialization:

```javascript
ZoomMtg.init({
  helper: './helper.html',
  // ...
});
```

The other is to configure the Content-Security-Policy (CSP) header so that scripts and connections to Zoom domains are allowed:

```
Content-Security-Policy: 
  script-src 'self' 'unsafe-inline' 'unsafe-eval' https://zoom.us *.zoom.us blob:;
  connect-src 'self' https://zoom.us https://*.zoom.us wss://*.zoom.us;
```

The `connect-src` line includes `wss://*.zoom.us` alongside the two HTTPS entries.